**An earlier warning about a filling conversation**

Long debugging sessions on a game engine are normal for Mateo. He wants to see how full the conversation is getting well before the halfway point, but the chat panel in VS Code shows no gauge early on.

The gauge is the context indicator in the Claude Code VS Code extension, and `claudeCode.contextUsageThreshold` decides when it appears. The indicator shows once context usage exceeds the percentage in this setting. The default is `50`, which is why Mateo sees nothing during the first half. The setting requires extension v2.1.330 or later.

He searches VS Code's settings for `claudeCode.contextUsageThreshold` and enters a lower percentage. The indicator is also where he can compact the conversation: with the **New Look** setting on, he clicks the indicator and then **Compact**, and with it off, he just clicks the indicator.